**Where on disk do skills land in a self-hosted Claude Managed Agents sandbox, and what fetches them?**

Look in `{workdir}/skills/`, the `skills` folder under the worker's working directory. The SDK's `EnvironmentWorker` or `AgentToolContext` does the fetching, and it needs two inputs for that: a `client` and a `session_id`. If the folder stays empty, check that both were provided.

This step exists only for `self_hosted` environments. In a `cloud` environment, where Anthropic runs the container, the skills download is automatic. For self-hosted sessions the skills are still stored by Anthropic and are copied into your sandbox for the session.